**Q: We launch Claude for Education next term. Can we sort out how users report problems after we see what comes in?**

Anthropic recommends doing it earlier: set up a documented support channel for user escalations before going live at your university. Anthropic Support works directly with Primary Owners and Owners, while individual users either self-serve with the Claude Help Center or escalate questions through university support channels. That makes your channel the place where students and faculty go when the Help Center doesn't resolve their question, so have it in place and documented before launch.